Suppose an existing Claude Managed Agents agent should receive the same instruction every Friday at 8 PM New York time, in an environment that is already set up. The Python code below arranges that by creating a scheduled deployment, a beta feature, through `client.beta.deployments.create`.

```python
message = {
    "type": "user.message",
    "content": [{"type": "text", "text": "Run the weekly compliance scan."}],
}
deployment = client.beta.deployments.create(
    name="Weekly compliance scan",
    agent=agent.id,
    environment_id=environment.id,
    initial_events=[message],
    schedule={"type": "cron", "expression": "0 20 * * 5", "timezone": "America/New_York"},
)
```